**Our team keeps a list of approved terms and house style rules. My understanding is that the DeepL plugin for Claude applies them on its own, so I don't have to restate them for each translation. Have I got that correct?**

Yes, according to the plugin's listing in the Claude marketplace. It names three kinds of organizational settings that are applied automatically: glossaries, style rules, and custom instructions. The listing gives the result as consistent terminology and brand voice across languages. In its exact words: "Your organization's glossaries, style rules, and custom instructions are applied automatically, so terminology and brand voice stay consistent in every language." The plugin translates text and entire documents across 100+ languages from a Claude chat.